**How an MCP client starts receiving task status updates**

To have a Model Context Protocol (MCP) server push `notifications/tasks` updates about asynchronous tasks, a client first tells the server which tasks it cares about. Under the Tasks Extension (SEP-2663, created 2026-04-27), it collects their IDs into a string array and places that array in an optional field nested in the request's params:

```typescript
params: {
  // Other existing fields...
  notifications: {
    taskIds?: string[];
    // Other existing fields...
  };
};
```

The request carrying `params.notifications.taskIds` uses the method `subscriptions/listen`, for which SEP-2575 is the reference.